Claude Desktop on third-party (3P), the mode that uses an inference provider the organization configures, doesn't let end users edit a configuration delivered by mobile device management (MDM). Users can still switch from it to standard Claude Desktop by signing in to claude.ai. On Claude Desktop 2.37337.0 or later, a user who signs in to any organization that uses the admin console can also move the device to that organization's configuration. Restricting the device to Claude Desktop on 3P in the MDM profile prevents both changes.